**Q: Which setting raises the block limit in Claude Code auto mode? I want it to tolerate more than three blocks before it pauses.**

There is no such setting. Auto mode, where a classifier model reviews actions instead of you, pauses and prompts you after 3 blocks in a row or 20 blocks total, and you can't change either threshold.

The total isn't a one-time allowance. When Claude Code asks for your approval at 20 blocks total, it resets that count, and approving the prompted action resumes auto mode.

What you can do is reduce the number of blocks. Repeated blocks usually mean the classifier lacks context about your infrastructure, so have an administrator add trusted repos, buckets, and services through the `autoMode.environment` setting.